**Deciding Whether Replicant MCP Fits an Android Task**

This guide is for a developer who works on Android apps with Claude and is considering Replicant MCP. The plugin appears in the Claude marketplace as an Android MCP (Model Context Protocol) server for AI-assisted Android development. It builds APKs, the installable packages of Android apps, and it also launches emulators, manages devices, automates UI and analyzes logs. Each question below matches a kind of work to what the marketplace listing offers.

**Does the task involve building or testing?** Replicant MCP does both with Gradle, a build system. Its four Gradle tools are `gradle-build`, `gradle-test`, `gradle-list` and `gradle-get-details`.

**Is an emulator or a device part of the work?** The server manages both via ADB, the Android Debug Bridge. Its ADB tools are `adb-device`, `adb-app`, `adb-logcat` and `adb-shell`, and `emulator-device` completes the group of five.

**Will the app's interface need to be driven or seen?** UI interactions are automated through accessibility services, and the server can capture screenshots.

**Are logs needed?** Replicant MCP analyzes output from logcat, Android's log stream.

**How does the developer want to direct the work?** The listing states that building, testing, device management, UI automation, screenshots and log analysis all happen through natural conversation with Claude.

A developer whose task matches one or more of these can start from the "Add to Claude" link on the Replicant MCP listing.